The author of a crossword-clue helper dislikes carrying a networking import just to set a connection time limit and a proxy for Claude requests. Upgrading to the `anthropic` Python SDK 1.x seems to mean swapping that import for another one and declaring a new dependency.

There is a shorter path. The SDK re-exports `anthropic.Timeout`, `anthropic.DefaultHttpxClient`, `anthropic.DefaultAsyncHttpxClient` and `anthropic.DefaultAioHttpClient`. All four are unchanged in 1.x and already based on `httpx2`, the fork of `httpx` that 1.x requires for HTTP objects passed in. They are the preferred choice wherever they let a module drop its `httpx` or `httpx2` import entirely:

```python
from anthropic import Anthropic, DefaultHttpxClient, Timeout

client = Anthropic(
    timeout=Timeout(60.0, connect=5.0),
    http_client=DefaultHttpxClient(proxy="http://proxy.example"),
)
```

A module that also builds `Limits` or a transport such as `HTTPTransport` takes those objects from `httpx2`.